# What a Claude Tag Bundle's repository lists are

A Claude Tag Bundle can give Claude access to GitHub repositories wherever the Bundle is attached in Slack. Through the Claude Tag API, your own systems can read and replace those repositories, so that Claude can work with each team's code from Slack. The capability is in beta under the header `experimental-claude-tag-2026-10-21`, and only Claude Enterprise organizations can use the Claude Tag API.

## Two levels of access

Every Bundle carries two lists. The write access list appears in the API as `repositories`, and the read-only list appears as `read_only_repositories`. A Bundle might let Claude write to the repository for your app while only reading the one for your documentation. Write access includes reading, so a repository on the write list needs no second entry for Claude to read it.

## The role of the GitHub App

Claude gets to a repository through its GitHub App, which is installed in a connected GitHub organization. That installation determines which repositories the App reaches. A repository that you add to a Bundle must belong to a connected organization, and the App must reach it there.

## Single repositories and whole organizations

An entry such as `acme/api` names one repository. An entry in the form `owner/*` is broader: `acme-labs/*` covers every repository that the GitHub App reaches in the `acme-labs` GitHub organization. Its coverage grows over time, because it includes repositories that the App reaches later.